**Two teams, two values, one member**

Dana belongs to two role-based access control groups in a Claude Enterprise organization. For one organization-owned plugin, the first group holds `available` and the second holds `auto_install`. Dana gets `auto_install`, the more permissive of the two, and the organization-wide value does not enter into it. A colleague in no group holding a setting gets that organization-wide value. Deleting the second group would remove its settings from all plugins, leaving Dana with `available`. These are the rules for group installation settings, of which a plugin holds one per group.